**Redirect URI registered under the wrong platform for Claude Desktop**

Placing `http://localhost` under *Web* on the Entra app registration breaks browser sign-in for the local Microsoft 365 connector in Claude Desktop on 3P, because the URI belongs under *Mobile and desktop applications*. Leaving the URI out or mistyping it has the same effect, and so does the equivalent mistake with the platform's broker redirect URI when sign-in goes through the OS identity broker. The error message names the URI that needs adding or fixing. Microsoft Entra reports all of these as the redirect mismatch `AADSTS50011`.